**Q: My understanding was that tagging through the API only applies to shared Claude Enterprise projects. Can a script clear a tag from someone's private project?**

It can. The Admin API project tag scopes act on projects across your whole organization, and private projects are included. An Enterprise Admin API key with `write:project_tags` sets or removes the tags on each project, private or not, and it can add values to a tag's list.

The same reach applies to reading. `read:project_tags` returns your organization's tags, each tag's list of values, and the tags set on each project. Select both scopes if the script checks current tags before clearing them. The Admin API for project tags is in beta.